# Questions about AWS session names from the Claude apps gateway

These answers are for operators reading AWS records produced by an Amazon Bedrock upstream of the Claude apps gateway.

**Why does all usage appear under one IAM principal?**
That is the default: one credential signs the Bedrock requests of every developer. To split usage by person, add `session_name: email` to the upstream's `assume_role` block in `gateway.yaml`. On a gateway running Claude Code v2.1.281 or later, each developer's model requests are then signed with their own assumed-role session, named by email.

**Can sessions be named by something other than email?**
Yes. `session_name: sub` uses the developer's user ID.

**Per-developer names are on, so what is the `claude-apps-gateway` session?**
It collects the gateway's token-counting calls. The one-token request that the gateway sends when it can't count is recorded there too.

**Why does a session name contain `=` followed by hex digits?**
The gateway keeps only ASCII letters, digits and `_+,.@-` unchanged. Every other character is encoded as `=XX`, with one such group per UTF-8 byte, so a character that takes two bytes produces two groups. An address such as `dana.lee+work@example.com` needs no encoding.

**Why does a name end in a hash?**
The name exceeded 64 characters. In that case the session is named with a prefix plus a hash.

**A developer has no session at all. What happened?**
Check whether their token includes the claim that `session_name` points to. Without that claim, the gateway doesn't send their requests through this upstream. The operator log tells you to switch to `sub` or to set `oidc.email_claim`.